# Code review: parsing List Academy Enrollments in Python

This review covers plain Python that handles the JSON body returned by the Claude API's beta endpoint `GET /v1/organizations/academy/enrollments`. The endpoint lists members' progress in Claude Academy courses. It serves Claude Enterprise organizations only, and it excludes Claude Platform (Claude Console) organizations and those with HIPAA readiness enabled.

The submitted function was meant to collect the email addresses of members who have started a lesson:

```python
def learners(body):
    return [e["actor"]["email_address"]
            for e in body
            if e["status"] == "in_progress"]
```

**Comment 1: the body is an object.** A 200 response has two top-level fields, `data` and `next_page`. The enrollments are in `body["data"]`. The function also discards `next_page`, the token that the caller sends as the `page` query parameter to retrieve the next batch.

**Comment 2: `status` is nested.** The API returns `"status": {"type": "enrolled"}`, an object with a `type` field, so comparing it to a string never matches. Compare `e["status"]["type"]` instead. Wherever completion is counted, treat a status `type` that the code does not recognize as not completed.

**Comment 3: check the actor type first.** An actor with `"type": "user_actor"` carries `email_address` and `user_id`, such as `user@example.com` and `user_01WxYzAbCdEfGhJkMnPqRsTu`. Because other actor types can be added, the code should test `type` before it touches those fields.

The revised version:

```python
def learners(body):
    emails = [e["actor"]["email_address"]
              for e in body["data"]
              if e["actor"]["type"] == "user_actor"
              and e["status"]["type"] == "in_progress"]
    return emails, body["next_page"]
```